**Finding out in a script why an MCP Inspector run failed**

A CI job or shell script that needs the reason for a failed MCP Inspector CLI run has two stable signals and no need to match message text. The first is the exit code, where each non-zero value stands for a fixed class of failure. The second is one line of JSON on stderr, such as `{"error":{"code":"auth_required","message":"Unauthorized","status":401,"url":"https://api.example/mcp"}}`. That line is the error envelope, and it can be read by merging the streams, taking the last line and passing it to `jq`:

```bash
mcp-inspector --cli https://api.example.com/mcp --transport http --method tools/list \
  2>&1 | tail -1 | jq .error
```